`strictKnownMarketplaces` and `extraKnownMarketplaces` can be set together in Claude Code's `managed-settings.json` to restrict plugin marketplaces and pre-register one for all users. Their formats differ. The first takes an array of direct source objects, while the second takes named marketplaces, each with a nested `source` object. Here `acme-tools` is the marketplace name:

```json
{
  "strictKnownMarketplaces": [
    { "source": "github", "repo": "acme-corp/plugins" }
  ],
  "extraKnownMarketplaces": {
    "acme-tools": {
      "source": { "source": "github", "repo": "acme-corp/plugins" }
    }
  }
}
```